Handling invoices, payments and billing data through plain-language requests to an AI assistant is the purpose that the Claude marketplace listing gives for the Zoho Invoice MCP Server. The marketplace on claude.com carries this server as the Zoho Invoice plugin, with an option to add it to Claude.